**Q: An older project of mine sets `maxThinkingTokens` in the TypeScript Agent SDK, and I was about to copy that into a new one. Is it still the right way to control thinking?**

No, `maxThinkingTokens` is deprecated. It is a number in the `Options` object for `query()`, defaulting to `undefined`, that specifies the maximum tokens for the thinking process. The replacement is the `thinking` option, so write the new project against `thinking` and move the older project over as well.

A related but separate option is `effort`, which accepts `'low'`, `'medium'`, `'high'`, `'xhigh'`, or `'max'`. It controls how much effort Claude puts into its response and works with adaptive thinking to guide thinking depth. The direct successor to `maxThinkingTokens`, however, is `thinking`.